Claude Dashboards and Claude Motion are two Anthropic products announced in a post titled "Build live dashboards and animate explainers with Claude." At the time of that announcement, both were in beta. The same post reported a change for three other Claude products: Docs, Slides, and Design had come out of beta and were available on every Claude plan, including the Free plan.